**Keeping a local copy of the organization list current**

A stored list of organizations goes stale as membership changes, and the Claude Compliance API gives two ways to catch up. One is to relist on a schedule with List organizations, reading all pages each time by following the `next_page` token to the end. The other is to query the Activity Feed for membership events, which appear under the types `org_deletion_requested`, `org_deleted_via_bulk`, `org_parent_join_proposal_created`, and `org_join_proposal_decided`.